Two operations coordinators at a software company each assume the other sent in the supporting material for their organization's verification. Their email threads settle nothing, and neither wants to submit it twice.

The Compliance API activity feed records the submission. An activity of type `verification_evidence_submitted` means verification evidence was submitted for an organization's verification, and the `activity_types[]` query parameter narrows the feed to it:

```
GET /v1/compliance/activities?activity_types[]=verification_evidence_submitted
```

Each result includes `actor`, which shows who performed the activity; `verification_id`, the tagged ID of the verification the evidence was submitted for; and `verification_type`, a string giving the type of that verification. The fields `id`, `created_at`, `organization_id` and `organization_uuid` are optional. Before concluding that nothing was sent, the coordinators should page until `has_more` is `false`, since a short page isn't necessarily the last.